A pharmacist asks Claude to compare the methods of two drug interaction papers. Claude works through the complete text of the first one, but for the second it returns only the title, authors, abstract and a link. He wonders whether something is broken.

This is how Claude's PubMed connector works. Full text is available only for articles in PubMed Central (PMC), the free full-text archive of biomedical literature. PMC contains approximately 8 million full-text articles, while PubMed contains over 36 million citations with abstracts, so many papers that Claude can find are not papers that it can read in full.

When the full text isn't available, Claude can provide relevant metadata (title, authors, abstract) if available, and it can supply a link to the full article. The pharmacist can follow that link to review the second paper's methods himself.